A chess-coaching app knows when a student has just lost a queen, and it wants the very next reply to skip opening theory and cover only that mistake. The developer currently adds the note to the student's message, so it is sent and paid for on every later request.

The Claude Messages API has a better fit in beta: the turn-scoped system message. It is a `role: "system"` entry in `messages` that reaches the model for one turn, then stays in the history at no token cost. Place it directly after the student's message:

```json
{
  "role": "system",
  "clear_at": "next_user_message",
  "content": "The student just lost a queen: cover only that move."
}
```

Send the beta header `mid-conversation-system-clear-at-2026-08-21`. The text stops reaching Claude once a later user message exists. The same mechanism serves per-step nudges in an agent loop.